`claude-for-msft-365-install/` is a directory of admin tooling in Anthropic's anthropics/financial-services repository. It is meant for firms that run Claude inside Excel, PowerPoint, Word and Outlook through the Microsoft 365 add-in. The tooling provisions that add-in against the firm's own cloud, meaning Vertex AI, Bedrock or an internal LLM gateway, instead of Anthropic's API.